Separating code execution charges from token and web search charges comes down to matching one label. A reporting script for a Claude Console organization should read the description field of each cost result and keep those filed under `Code Execution Usage`. Token usage reports can't supply this number, because `/v1/organizations/usage_report/messages` excludes code execution. The label is found in responses from `/v1/organizations/cost_report`, the cost endpoint of Claude Platform's legacy Usage and Cost API.